**Tracking a deployment's pauses and other changes by webhook**

When a deployment is paused or unpaused, the Claude API beta webhooks have a dedicated event type for each direction: `deployment.paused` and `deployment.unpaused`. Creation, updates, archiving and deletion are covered by `deployment.created`, `deployment.updated`, `deployment.archived` and `deployment.deleted`. To know which deployment triggered any of these six events, read `deployment_id` from the payload's `data` object.